Every day, an Enterprise Frontier Safeguards (EFS) bucket receives S3 Inventory reports about itself, listing all versions of objects in `slab/` and `media/` and in the matching folders under `safeguards-data/`. The reports land in the bucket's inventory prefixes and expire in 14 days. The bucket keeps object versions, permits no public access, and encrypts by default with `aws:kms`, a bucket key, and a rotating `SYMMETRIC_DEFAULT` key that the account root administers. The CloudFormation template marks the bucket with this tag:

```yaml
Tags:
  - Key: anthropic-efs-template-version
    Value: "2"
```